**Q: The Quo plugin for Claude only covers phone calls, right? The tagline makes it sound that way.**

No, it covers more than calls. The tagline on the Quo plugin's listing in the Claude marketplace is "Surface call insights and missed opportunities," which does put calls first. But connecting Quo, a business phone system, gives Claude access to your customer conversations across three kinds of data: calls, text messages, and contacts. The plugin's tools reflect that range. There is `fetch-call-transcripts` for calls, `fetch-messages` for messages, and `list-contacts` and `get-contact` for contacts.